**Q: When Claude joins a fresh incident channel during an outage, it just waits until somebody tags it with a question, doesn't it?**

Not with the claude-tag-oncall plugin. Its `incident-init` skill acts the moment Claude lands in a new incident channel. It brings in the oncall memory (the shared notes teams saved during setup), picks the matching team's section, and posts one short message. If the channel was plainly opened for a live outage, `incident-init` goes further and hands straight to the investigation with nobody having asked. Responders then arrive to a briefing rather than a blank channel: what broke, why, and a proposed fix. That fix waits for a person to confirm it.